An extraction schema often has a field, such as a middle name, that some inputs can't fill. On Claude Sonnet 5.6, a structured output or strict tool schema expresses this with two alternatives: the field's own schema and the null type.

```json
{
  "middle_name": {
    "anyOf": [{ "type": "string" }, { "type": "null" }]
  }
}
```

This `anyOf` form is the replacement for `nullable`. That keyword falls outside JSON Schema, and with structured outputs or strict tools, Claude Sonnet 5.6 answers most nonstandard keywords with a 400 error, so delete them from the schema.